**Claude Fable 5.2 keeps spawning subagents in my tests, but my system prompt barely mentions them. Where could this be coming from?**

Look beyond the system prompt. A standing instruction to delegate, meaning a line that tells the model to hand work off to a subagent, can also live in your skills and your agent files. Those lines may have been written with an earlier model in mind.

Before you migrate to Claude Fable 5.2, read through all three places: system prompts, skills and agent files. The removal step is conditional on what you observe. If testing shows the model delegating too much, as yours does, take out the delegation lines that you no longer need. This can matter for spend, since subagents can make up a large share of a session's cost.